Before you design a plan in which your company absorbs the cost of some Claude API requests, find out whether that option is open to your organization. Linked billing (beta) makes the payer a choice on each request: one call can be charged to the customer's linked Claude organization and the next to you, the operator. The exception is an organization that Anthropic has limited to billing customers, which must charge the customer every time.